**I want to reuse a base class across several response types for Claude structured outputs in Java. I assumed the parent's fields would show up in a sub-object. Is that right?**

No, they appear at the same level as the subclass's own fields. In the Claude Java SDK, which derives the JSON schema for Claude's response from your class, inheritance yields flat JSON. Here `Derived` extends `Base`:

```java
static class Base {
    public String a;
}

static class Derived extends Base {
    public String b;
}
```

Deriving the schema from `Derived` produces output with both properties in a single object:

```json
{
  "a": "hello",
  "b": "world"
}
```

Sub-objects come from composition. If you want nesting, declare the shared class as the type of a field in place of extending it.